Priya maintains an Android team's internal tooling and has just built a command-line chatbot in Kotlin by following the Model Context Protocol (MCP) "Build an MCP client" tutorial. It connects to two of her team's tool servers without trouble. A third server, set up last week to accept only protocol version 2026-07-28, will not work with it, and she has spent an afternoon checking her code for a typo.

A protocol mismatch explains the failure. The tutorial's Kotlin client uses MCP protocol version 2025-11-25, which is the version supported by the latest stable release of the MCP Kotlin SDK. It can connect to any server that accepts 2025-11-25. It cannot connect to a server that accepts only 2026-07-28. Before pointing this Kotlin client at a server, Priya should confirm that the server accepts 2025-11-25.